**`fallback_message` versus a refusal**

A `fallback_message` entry in `usage.iterations` marks a response written by a fallback model under server-side fallback, which works with message threads (beta) on the Claude API. The SDK thread helper retains that response, whereas it discards a refused turn. Because the API doesn't store a fallback model's turn, the helper skips the continue attempt and the 404 it would bring. Its next turn is a create request containing the full conversation, with `model` and `fallbacks` still at the values you set.